**Controlling spend without locking out the whole organization**

To keep Claude Enterprise spending under control, Anthropic recommends putting limits in place at three levels: for the organization, for groups with role-based access controls (RBAC), and for individual users. One of the three carries a particular risk. Hitting it takes Claude Enterprise access away from every account in the org at once, so a Primary Owner or Owner should pick its amount carefully. That setting is the Organization level of the spend limit hierarchy, the hard ceiling for spend controls.